**What Claude can see of passwords and card fields**

When Claude takes a screenshot or reads a page in Claude Desktop on third-party (3P), recognized password, one-time code, card, and Social Security number fields are left out. Two gaps remain. Scripts that Claude runs on the page can read those fields, and Code sessions expose them on `localhost` pages and in local files. Version requirements differ by surface: 18.35363.0 or later for Code sessions, 6.28899.2 or later for tasks. This protection is part of the built-in browser, the **Browser** pane inside the app.